**Q: I only get part of our remote sessions back from the Compliance API. I planned to decode the page token and save it in our database as a permanent bookmark. Good idea?**

Use the token for paging only. A List remote sessions response (`GET /v1/compliance/apps/sessions/remote`) contains a `data` array of sessions and a `next_page` token. Send that token back in the `page` query parameter to get the following page, and repeat until `next_page` is null, which means no rows exist after the current page.

The token, which looks like `page_AAE...`, is opaque. Its format may change without notice, so you should neither parse it nor store it long-term. Pass it back exactly as received while you walk through the results.